**My understanding is that in bypass permissions mode, a dangerous `rm` in VS Code gets denied immediately instead of waiting on me. Do I have that right?**

Yes, as of Claude Code 2.1.309. That version changed the prompt for dangerous `rm` and `rmdir` commands in bypass permissions mode, in both the Desktop app and VS Code. The command is now denied at once, and the denial comes with a hint on rewriting it.

The stated purpose is to let unattended sessions keep going. The change names the Desktop app and VS Code specifically, and it applies to bypass permissions mode.